Priyanka maintains an integration for a freight-booking service. She has written 140 step-by-step playbooks that customers' coding assistants should be able to pull in, and one of them bundles a large folder of carrier reference files. She wants to know how much she can ship.

In Claude Code, playbooks delivered this way are MCP skills: skills served by a Model Context Protocol (MCP) server. Each server shows up to 100 skills, so her 140 have to be merged or trimmed to fit.

A second set of limits covers skills that Anthropic scans for security, such as those from third-party Directory connectors that users add on claude.ai. A scanned skill is limited to 16 MiB and 512 files. Priyanka checks the total size and the file count of the carrier playbook against both numbers before publishing.